A tool call in Claude Code's auto mode may be refused with the words "a hook changed this call's input after auto mode reviewed it." That wording shows up in interactive terminal and VS Code sessions that connect directly to the Anthropic API. It means the server-side classifier review didn't cover the input that was about to run. The cause is a `PreToolUse` hook, which fires before a tool executes, that rewrote the call through `updatedInput` while leaving `permissionDecision` out of its output.